Researching any company, following the movements of a market and its competitors, preparing for a competitive deal, and finding out what is being said publicly about oneself are the four jobs named in one Claude marketplace listing. The listing groups them under the heading of company and market research, and the plugin it describes is LMTY Skills.